Devon teaches high school chemistry and has little patience for setup screens. A colleague mentions a plugin that makes your installed skills chat like characters, and Devon has two doubts. He expects to spend an evening adjusting settings, and he suspects that his odd mix of skills is not the kind the plugin was designed for.

The marketplace listing for Skill Campfire addresses both doubts in one line: "Zero config — works with any skill set." By the listing's account, the plugin needs no configuration, and it does not depend on a particular collection of skills. Skill Campfire turns installed Cowork skills into characters who hang out, joke, argue and bond around a virtual campfire, and the listing says any set will do. Devon's step is to choose "Add to Claude" on the plugin's page in the Claude marketplace.